**Q: I recorded a demo in Tella and rambled for ten minutes when it should be about two. Can Claude shorten it, or will I be doing that by hand?**

You can ask Claude to do it through the Tella connector, which brings your Tella video library into Claude. Tightening a 10-minute recording into a 2-minute cut is one of the example requests in Tella's Claude marketplace listing.

Smaller edits work the same way, in plain language. You can ask Claude to trim a clip, to cut a section by quoting the transcript, or to remove silences and filler words from the recording.